A custom Skill upload on Claude Platform makes your own Agent Skill available in a workspace. It accepts a zip archive or individual file objects, and the total must stay under 30 MB, measured uncompressed. For a whole directory, the Python SDK offers `files_from_dir()`, the Rust SDK offers `Upload::from_dir()`, and the CLI offers `ant apply`. This command builds an archive from a Skill folder:

```bash
zip -r financial_skill.zip financial_skill/
```